Her company's escalation rules already fill several pages, and a contracts manager dreads retyping them from memory into a setup interview. The corporate-legal plugin's cold-start-interview skill, in Anthropic's claude-for-legal repository, tells Claude to assume the answer exists somewhere. When a question concerns information that is probably written down (company description, playbook, escalation matrix, style guide, handbook, jurisdiction list or matter portfolio), Claude is to prompt for a link or a paste before asking her to type it. The default ask for anything longer than a sentence is "Paste a link or a doc, or give me the short version." The skill's reasoning is that an interviewer who makes people re-type what they have already written "has failed the first job of an interviewer." She can paste the escalation matrix or link to it.